**Setting how hard Claude works on a long research task**

For benchmark-length agentic search, the Claude Cookbook's Python harness (June 25, 2026, model `claude-sonnet-5-5`) asks for the `max` effort level, lets thinking adapt, and allows three million tokens in total. Effort and the beta task budget share the output config, while thinking has its own setting. Together with compaction, a beta that summarizes long histories, they form the four Messages API request-level parameters governing work level and context management.

```python
OUTPUT_CONFIG = {"effort": "max", "task_budget": {"type": "tokens", "total": 3_000_000}}
THINKING = {"type": "adaptive"}
```